**Request to the identity team: four answers we need for Claude sign-in**

Hello identity team,

We connect Claude Enterprise to our contracts MCP server through an MCP tunnel, and OAuth sign-in against your authorization server fails. Your answers will decide how we fix it.

**1. Where is the metadata, and which hostnames does it list?** The usual paths are `/.well-known/oauth-authorization-server` and `/.well-known/openid-configuration`. Left to its default, Claude takes its URLs from that document and from our MCP server's `/.well-known/oauth-protected-resource`. Internal hostnames, which are normal for a private server, make sign-in fail.

**2. If the server is public, does it filter by source IP?** An allowlist that blocks Anthropic's outbound IP addresses breaks sign-in as well.

**3. Does the server add its own issuer to the redirect after sign-in?** Keycloak does. A yes means that we use Tunnel OAuth configuration, a connector setting that holds the URLs, instead of split metadata, which rewrites the documents to list a tunnel hostname for Claude. We make the same choice if clients on our network read either document to sign in, if we can't edit both, or if you prefer no tunnel hostnames in them.

**4. Is there an address that serves only the OAuth endpoints?** We will add a tunnel route named `auth`. Claude reaches it at the route name plus our tunnel domain, for example `https://auth.abc123.tunnel.anthropic.com`, with no port in the URL and no connector for the route. Whatever host and port we target, all of its paths become reachable by Claude and by any process that can reach the proxy.

On our side, the Helm tunnel is running with its route to the MCP server, and an Owner is ready to add the connector.